**Setting up Claude Code on Google Cloud without exporting variables**

Exporting environment variables by hand is unnecessary for a person who wants Claude Code on Claude Models on Google Cloud (Google managed). There is a route that checks which Claude models the project is able to invoke, offers to pin them, and writes the outcome into the user settings file. That route is the login wizard, opened by choosing 3rd-party platform and then Google Vertex AI, the login prompt's name for Agent Platform.